While wiring up agent access, a developer at a pet grooming appointment app compares the audience field of an incoming token to a plain string. The comparison fails because the field arrives as a list, and she isn't sure what else the list could contain.

The token is a Claude Managed Agents workload authorization grant (beta, available by request), a short-lived JWT sent to her OAuth token endpoint. Its `aud` claim is an array with one entry, the issuer URL of her authorization server:

```json
{ "aud": ["https://auth.example.com"] }
```

The value is taken from her server's metadata and written exactly as it appears there. It differs from the customer issuer in `iss`, which is an Anthropic URL. The check passes when `aud` is exactly her server's issuer, either as a string or as the only item in an array.